At a small brewery, a Python command-line script asks Claude Opus 5.6 to schedule batches across the fermenters. The terminal sits silent until the plan begins, and the head brewer keeps pressing Enter to check that it's alive.

Thinking titles, a Messages API beta, give the script short status lines to print while Claude reasons. The request must stream through the beta client, send the beta name, and set `display` to `"titles"`:

```python
client = anthropic.Anthropic()

with client.beta.messages.stream(
    model="claude-opus-5-6",
    max_tokens=16000,
    betas=["thinking-display-titles-2026-12-01"],
    thinking={"type": "adaptive", "display": "titles"},
    messages=[
        {
            "role": "user",
            "content": "Schedule eight beer batches across three fermenters.",
        }
    ],
) as stream:
    for event in stream:
        match event.type:
            case "thinking":
                print(event.thinking, end="", flush=True)
            case "text":
                print(event.text, end="", flush=True)
```

Titles arrive in `thinking` events, and the schedule arrives in `text` events. Each title already ends in a newline, so `end=""` still prints one per line.